**Our standard policy for 5xx is exponential backoff with five attempts. Can I apply it to customer token refreshes at `auth.claude.com`?**

Don't. For Linked billing in the Claude Platform OAuth beta, a `5xx` or a network drop after the request went out means that the refresh might have worked and replaced your token. The exception is a `503` refusal, marked by `retry-after` plus a top-level `"type": "error"`.

Resend exactly once, immediately. The second request has to reach `auth.claude.com` within 30 seconds of the replacement. That moment is invisible to you, so start the clock when you sent the first request and allow for travel time. If new tokens come back, store them and use only them. Should the retry return anything else, get no answer, or be unable to leave in time, don't send that token again.